The Claude Desktop app is required whenever Claude Cowork works on local files, desktop applications, or the browser. Claude Cowork is the product in which Claude carries out multi-step tasks delegated by a user. The desktop app is available for macOS, Windows, and Linux. Linux support is in beta and covers Debian and Ubuntu.